Most customers of a laundry-pickup service never state a water temperature or detergent, so the ordering bot's developer let those settings, and many others, be left blank. Requests to Claude Mythos 5 then began returning `Schema is too complex for compilation.`

The message comes from structured outputs, the Claude Platform feature that compiles a JSON schema into a grammar constraining Claude's output. On Claude 5.5 and earlier models, the remedy matches the one for reaching the limit of 24 optional parameters: make parameters `required` where possible, because each optional one roughly doubles a portion of the grammar's state space.

Settings that always have a reasonable default are good candidates. The developer can require them and have Claude provide the default explicitly, such as "warm" and "standard":

```json
{
  "type": "object",
  "properties": {
    "temperature": { "type": "string" },
    "detergent": { "type": "string" }
  },
  "required": ["temperature", "detergent"],
  "additionalProperties": false
}
```